A `keybindings.json` written for a Claude Code version older than v2.1.283 needs no edit for its rewind menu bindings to work. Back then, the message list paid no attention to `Select` bindings, reached its ends with default keys like `Shift+K` and `Shift+J`, and had dedicated actions. A binding to one of those old actions now runs as the equivalent Select action within that list. The old names are `messageSelector:up`, `messageSelector:down`, `messageSelector:top`, `messageSelector:bottom` and `messageSelector:select`.